**Q: I'm new to all this and keep seeing the word "fine-tuning" next to Claude 3 Haiku. What does it actually mean?**

Fine-tuning means making a customized version of an existing model. You train that version so that it excels at highly tailored workflows, meaning the specific jobs you need done. Anthropic, in its July 10, 2024 announcement of fine-tuning for Claude 3 Haiku in Amazon Bedrock, called it a popular technique for improving model performance. The result is your own variant of the model, for example a custom Claude 3 Haiku shaped around one particular task, such as classifying text.